**How do I choose the actual number for a timeout or call cap on my Claude agent? I was going to set it tight to push things along.**

Set it above what healthy tasks need. Before shipping any limit on a Claude API task, go through your recorded tasks and count how many it would have ended, then how many of those were answered correctly. Those correct answers are what the limit would have cost you. Also run your eval with the limit in place. A limit the model can see adds pressure to finish, which can cost quality, and an enforced stop that fires costs an answer. The same method applies to limits on tokens, calls and seconds.